Blocked WSL sessions are the risk when older Claude Desktop versions in a third-party (3P) deployment receive more than 16 usage tags or a pricing multiplier greater than 1, so every device should be updated first. The higher limits came with v20.24353.0 on 2027-01-05: as many as 64 tags in the beta setting `usageTags`, and a value of up to 10 for `inferenceModelPricingMultiplier`. That version also let administrators enter rates for long prompts and 1-hour cache writes, which belong in `inferenceModelPricing`.